A user who writes "we need to hire a senior PM, fully remote, USD 160–180k" has already given a role title, a location and compensation. Asking for those three again in Phase 1 is the mistake; the intended handling is for Claude to pull them from the message, confirm them in one sentence and query only what is still absent. Repeated questions are said to erode trust and slow the work. The example comes from the gotchas file of job-post-builder, a skill in Anthropic's small-business plugin that calls for "one focused clarifying question rather than a long form."